**The `acme` block of the SPIRE OIDC Discovery Provider**

`acme` configures the built-in ACME support with which the SPIRE OIDC Discovery Provider terminates TLS itself. The provider delivers its discovery document and JWKS (the trust domain's JWT signing keys) over HTTPS, and Anthropic reads them when validating tokens from workloads that federate with the Claude API.

```text
acme {
    email        = "platform@example.com"
    tos_accepted = true
}
```

The block is one of two options. The other is to place the provider behind a load balancer that terminates TLS.